**Is giving up ZDR the price of using CMEK on Claude Platform? That's what I've always understood.**

It isn't, provided that the workspace uses Enterprise Frontier Safeguards (EFS), which is in beta. The incompatibility you're remembering applies to legacy zero data retention (Legacy ZDR), which can't share a Claude Platform workspace with a customer-managed encryption key (CMEK).

EFS is itself zero data retention (ZDR), and an EFS workspace accepts a key. The workspace's Sealed Safety Data is written to storage that you own, and Anthropic encrypts that data under your key before writing it to your bucket. For ZDR and your own key in one workspace, choose EFS rather than Legacy ZDR. Keep in mind that data retention can't be turned off for a workspace after a key is attached.